**Stopping Claude from using the iOS Simulator tools**

A developer who no longer wants Claude to have tools for controlling simulated iPhones and iPads can remove them from within Claude Code Desktop on macOS. Those tools let Claude tap, type, and take screenshots of a device, and the screenshots are sent to Anthropic. To take the tools away, open the desktop app's settings and turn off simulator access. The iOS Simulator pane that these tools work with is in public beta.